A verdict of `<is_correct>true</is_correct>` in the recorded end-to-end evaluation of the Claude Cookbook's Retrieval Augmented Generation guide (July 2, 2024) meant that the pipeline's answer had passed two checks. The Generated Answer held all the critical information of the reference Correct Answer, and it contradicted none of it. The judge, Claude 3.5 Sonnet, did not penalize extra details, examples or additional metrics. One answer listed F1-score, consistency and interpretability beyond the reference's accuracy, cost and speed, and it was still marked correct.